Adaptive thinking has no off switch on Claude Sonnet 5.6; each Claude API request to that model runs with it. A request can ask for it by name:

```text
thinking: {"type": "adaptive"}
```

Leaving out the `thinking` field, which the C# and Go SDKs spell `Thinking`, gives the same mode. For applications that ran Claude Sonnet 5.5 with thinking turned off, the migration target is adaptive thinking with effort set to `low`.